Marek, an independent consultant, works at a desk in the mornings and spends afternoons on trains with only a phone or a borrowed browser. He wants to hand Claude longer research jobs, such as estimating the size of a client's market, and wonders whether he has to be at his own computer to do it.

The feature he wants is Cowork, a workspace in Claude. Cowork is available in the Claude Desktop app, which covers his mornings. It is also available on web and mobile, but there it works through remote sessions. Marek should not assume that remote sessions come with his subscription: he needs to check their availability for his plan before he counts on using Cowork from the train. To begin at his desk, he downloads Claude Desktop and starts a Cowork session.